After a two-day virtual summit, a data analyst named Tomás has to pull every post-event number into a dashboard and wants to know which data sets he can fetch. The partner-built Zoom plugin for Claude lists seven Reports operations in the Zoom Events API, and all seven use GET. Six of them share the prefix `/zoom_events/events/{eventId}/reports/`:

| Path after the prefix | Operation ID |
|---|---|
| `chat_transcripts` | `ChatTranscriptsReport` |
| `custom_reports/{customReportId}` | `getCustomEventReport` |
| `event_attendance` | `EventAttendanceReport` |
| `sessions/{sessionId}/attendance` | `SessionAttendanceReport` |
| `survey` | `EventSurveyReportApi` |
| `ticket_registration` | `EventRegistrationsReport` |

With the summit's event ID, Tomás can request chat transcripts, event attendance, survey results and registrations. The custom report also needs a `customReportId`, and the session attendance report needs a `sessionId`. Each path follows the base URL `https://api.zoom.us/v2`.